After configuring Claude Code to renew his Google Cloud login automatically, a site reliability engineer notices that the login command sometimes doesn't run when he expects it to. He suspects a typo in his settings.

Two designed behaviors of `gcpAuthRefresh`, the setting that names a credential refresh command for Claude Code on Google Cloud's Agent Platform (formerly Vertex AI), can explain it. First, Claude Code tests the current GCP credentials by requesting an access token before it launches the command. If they still work, the command is skipped. Second, that test has a five-second limit. When it doesn't complete in time, Claude Code skips the command as well and runs it only once a request fails with a credential error.

A skipped refresh therefore doesn't necessarily point to a mistake in his configuration.